**Two risks to the host when an agent runs on it**

Running agents on your own Docker host means their tools execute in containers on that very machine, so it should contain nothing that needs protecting. Network exposure is the other concern. The service speaks plain HTTP and is published on the loopback address `127.0.0.1` by default, yet some Docker Engine releases earlier than 28.3.3 let other machines on the local network connect too. Both cautions apply to the development-only Docker Compose stack of self-hosted Claude Managed Agents, whose server is published on port 8400.